**Q: I run a self-hosted worker inside a limited cloud sandbox. It doesn't create agents or touch vaults, so do the API restrictions matter to it?**

They do, because of how the worker reports back. In Claude Managed Agents (beta), a self-hosted worker delivers its tool results as session events, and sending session events is restricted from a `limited` cloud sandbox. The worker's calls therefore fail like any other session event call: 400 for the session's organization, and 400 or 403 for another organization. This error reaches sandboxes in stages from December 14, 2026, so a worker that functions there today can start failing later.